**Spotting stuck concepts in a flashcard deck**

A card that has fallen back to the lowest bucket, `new`, more than twice marks a concept the student is stuck on, one worth working through aloud via `/law-student:socratic-drill`. Such cards are called out in a per-subject snapshot that also lists how many cards exist, how they spread across buckets, how many are due today and how many were reviewed this week. That snapshot is what the `--stats` flag produces in the flashcards skill of Anthropic's claude-for-legal law-student plugin.